**Glossary: terms in a Claude CMEK setup with Azure Key Vault**

**CMEK.** A customer-managed encryption key. You create it in your own Azure Key Vault, give Anthropic access to it, and put it to use in Claude Platform or Claude Enterprise.

**Key Vault Crypto Service Encryption User.** The Azure role assigned to Anthropic's application, `anthropic-cmek-client-us`. Holding it, the application can read your key's metadata and use the key to wrap and unwrap other keys. The application requests no Microsoft Graph permissions.

**SKU.** The vault's tier, reported as `"standard"` or `"premium"`. It limits which key types can serve as the CMEK key.

**`RSA`.** The `--kty` value for a software-protected RSA key of 3072 bits or larger. It works in Standard and Premium vaults, and it is the only supported type in a Standard vault.

**`RSA-HSM`.** The `--kty` value for a hardware-protected RSA key of 3072 bits or larger. It needs a Premium vault.

**`oct-HSM`.** The `--kty` value for a hardware-protected 256-bit AES key. It also needs a Premium vault.

**Anthropic organization ID.** A UUID, used without the `org_` prefix. The Claude Console shows it on the [Organization](https://platform.claude.com/settings/organization) settings page. In claude.ai it appears on the **Organization and access** page under **Organization settings**. Whoever creates the key needs it.

**Organization tag.** A tag on the key in the form `anthropic-org-<ORGANIZATION_UUID>=true`, where the placeholder is the organization ID in lowercase. A key that already exists must have the tag added before it is used for CMEK, because verification fails without it.